Two different CI symptoms can share one cause. In the first, a Claude API resource that the previous `ant apply` run created, perhaps a scheduled deployment, is created again. In the second, the run refuses to apply at all, which happens when the previous run had updated a resource in addition to creating new ones. In both cases, check whether the earlier job's lockfile commit was pushed. The `ant` CLI behaves this way when a run's `claude-lock.json`, its record of created resource IDs, fails to arrive on the default branch.